`anthropic.NewClient(option.WithAPIKey("your-api-key"))` is the exception among ways to build a client in the Claude API Go SDK. It exists only for situations in which a specific key must be injected. API keys should not be hardcoded, and local development should use the form without arguments, which resolves credentials from the environment (`ANTHROPIC_API_KEY`, `ANTHROPIC_AUTH_TOKEN` or an `ant auth login` profile).

```go
// Preferred for local development
client := anthropic.NewClient()
```

```go
// Only when a specific key must be injected
client := anthropic.NewClient(option.WithAPIKey("your-api-key"))
```